Claude Duet's security infrastructure is subject to adversarial tests run by Anthropic. The company reports that red teams and an external firm penetration tested the app. Claude Duet, the Anthropic app in which Claude works as a proactive agent, is also covered by Anthropic's public bug bounty program.